"The answer was one word. Why were we charged for hundreds of tokens?" The question came from the operator of a marketplace whose listing moderator replies only "approve" or "reject". His developer had checked costs by measuring the text that came back, and then proposed hiding whatever reasoning the response still showed.

Neither step works for a Claude API call that uses thinking, the reasoning Claude does before it answers. The billed figure is `usage.output_tokens`. It contains the full thinking whether or not the response shows that thinking, so it won't match the visible text. The thinking `display` value controls what is shown, and the bill is identical for every value, so hiding the text saves nothing. The moderator's cost check should read `usage.output_tokens`, and it can read `usage.output_tokens_details.thinking_tokens` to see how much of that total was thinking.